Maximum capability joined with practical performance was how Anthropic characterized its most intelligent model on November 24, 2025. The model targeted advanced agents, complex specialized tasks, and professional software engineering. It brought step-change gains in computer use, coding, and vision, and it cost less than earlier Opus models. The release on Claude Platform was Claude Opus 4.5.